**`npm update -g` and Claude Code**

`npm update -g` respects the semver range (the span of allowed versions) from a package's original install. For Claude Code this means the command may not move you to the newest release, so it should be avoided. Upgrade an npm installation of Claude Code by running the install command with the `@latest` tag:

```bash
npm install -g @anthropic-ai/claude-code@latest
```